Some developers would rather have their application code request the identity token than have spiffe-helper maintain it in a file for the Anthropic SDK. For Claude API federation with Idira Secure Workload Access (SWA), where that token is a JWT-SVID carrying the SPIFFE ID, the option to choose is a token provider. Check first that your language supports it, because not all do and a third-party SPIFFE library is required. The SPIFFE ID in the rule has to be the workload's, not necessarily spiffe-helper's.